An engineer at an insurance firm looks after a years-old Node.js service that uses CommonJS modules throughout. He wants to add one script that hunts for bugs autonomously and uses `await` outside any function. He fears that this means converting hundreds of files to ES modules.

It doesn't. The TypeScript Claude Agent SDK can be added to an existing project with two commands:

```bash
npm install @anthropic-ai/claude-agent-sdk
npm install --save-dev tsx
```

The second package, tsx, runs TypeScript files directly. Because this project uses CommonJS, he names the agent script `agent.mts` rather than `agent.ts`. The `.mts` extension makes tsx treat that file as an ES module, so top-level `await` works in it while the rest of the project stays unconverted. Wherever the Agent SDK quickstart says to create or run `agent.ts`, he substitutes `agent.mts`.